Reviewing a surprising routing decision is easier with a summary of how Claude arrived at the intent. The Claude API provides one in the response's `thinking` blocks once the request includes this setting:

```
thinking: {"type": "adaptive", "display": "summarized"}
```

Code in a ticket router, such as one built on Claude Haiku 5.5, should not assume that such a block is present. On a simple ticket Claude can skip thinking, and that response contains no `thinking` block.